**Configuration review: a host allowlist for the `cma-sandboxes` chart on GKE**

A pull request proposes tightening outbound traffic for Claude Managed Agents (beta) sandboxes. The sandboxes run under the `cma-sandboxes` Helm chart, one pod per session, on a GKE cluster with Dataplane V2. The relevant excerpt of the values file:

```yaml
egress:
  mode: fqdnGke
  fqdnGke:
    hosts:
      - git.example.com
      - mirror.example.net
```

The author's description says: "With this change, sandboxes can't send data anywhere we haven't approved."

**Comment 1: a host is missing.** `fqdnGke` confines connections to port 443 on the listed hosts. These sandboxes don't use a proxy for the API, so `api.anthropic.com` must be added. Please also confirm that the two entries cover every host the agents' commands need.

**Comment 2: who controls DNS for `mirror.example.net`?** The default mode carries a list of blocked ranges, but `fqdnGke` carries none. Whatever address a listed name resolves to is allowed. Keep this entry only if we trust that host's DNS.

**Comment 3: the description overstates the result.** Three gaps remain after the merge:

- A sandbox can still place data inside DNS lookups.
- Once `api.anthropic.com` is reachable, code in the sandbox can call it with a Developer API key of its own. It can then use features that contact other servers, such as the MCP connector. The chart decides which hosts are reachable and has no say over what is sent to them.
- The chart's network policies don't cover ports on which the cluster's own nodes listen. This holds on every cluster and in either mode, and isolating the nodes is our job. The install guide on GitHub covers it under "Node isolation you own".

**Verdict:** changes requested.